A developer building an expense-review agent wants to let Claude run code during a task and to learn what that does to his bill. On the Claude API, the feature is the code execution tool, which goes into a request's tools list. The Claude Cookbook notebook "Cost Optimization on the Claude API" (August 9, 2026) defines it in Python and appends it to the existing tool definitions, `TOOLS`:

```python
code_exec = {"type": "code_execution_20260120", "name": "code_execution"}
tools = TOOLS + [code_exec]
```

He should measure before assuming a saving. In the notebook's claims-adjudication eval, adding the tool to Sonnet at medium effort with caching kept the score at 10/10 in both trials, but cost was $589 and $581 per 10k tasks, against $500 and $494 without it.